**`a key is written twice`**

`a key is written twice` is a settings error on a self-hosted Claude Managed Agents server, shown in the server log. It indicates that two sections in the settings file carry the same name. Merge those two sections into one, and then restart the server. The message is among the settings errors that can come up when configuring risk detection.